Someone who wants to manage LinkedIn through a conversation with Claude can find a plugin for that purpose on the Claude marketplace. It covers scheduling content, drawing ideas from a collection that its maker puts at 5M+ viral posts, and receiving analytics as plain answers. That plugin is Taplio, and its marketplace page is claude.com/marketplace/plugins/taplio. The listing sums up the offer in one line: "Run your LinkedIn by talking to Claude."